A revenue operations lead has spent months deciding which reps can view and edit which customer records. Now several reps want to update those records through Claude, and he wonders whether doing so would let a junior rep reach beyond the access he assigned.

The claude.com changelog entry for Salesforce in Claude addresses this directly: "The plugin works within your existing Salesforce permissions." After an admin connects Salesforce for the organization, each person adds the plugin from Customize > Plugins and signs in with their own Salesforce account. When the junior rep researches accounts, checks the pipeline, or updates Salesforce from Claude, the plugin operates within the permissions that rep already has in Salesforce. The access the operations lead set up there still applies. Salesforce in Claude is generally available on Team and Enterprise plans.